**The `resumption` parameter on a first request**

`resumption` is the request field that turns on Resumable Messages (beta) in the Claude API. The feature lets a long response pause and continue in a later request. On the first request of a turn, the field is `{"type": "enabled"}` with no token, and the `resumption-2026-10-08` beta header accompanies it. In the Python SDK, the header goes in `betas`:

```python
import anthropic

client = anthropic.Anthropic()
messages = [{"role": "user", "content": "Write a 20,000-word guide to SQL indexes."}]

with client.beta.messages.stream(
    model="claude-opus-5-6",
    max_tokens=32768,
    messages=messages,
    resumption={"type": "enabled"},
    betas=["resumption-2026-10-08"],
) as stream:
    response = stream.get_final_message()
```